**`[DONE]` missing from a customer-billed chat completions stream**

`[DONE]` never arrives when `linked_organization_billing_unavailable` cuts a streamed `/v1/chat/completions` reply in Claude Platform OAuth linked billing (beta). The final `data:` line carries an OpenAI error object, and its `error.code` is `billing_error`. Nothing changes at the HTTP level, because the Claude API had already returned status `200` by the time the reply was cut. A client detects the cut by reading that last `data:` line.